Preparing a talk for his book club, a librarian who uses Claude Max wants to explain how an AI company can study the ways people use its assistant while still looking after the information of those people. He has a vague memory that there is a named system for this but can't recall it.

The name is Clio, which analyzes usage patterns while protecting user data. The Anthropic Privacy Center at privacy.claude.com explains how in the article "How does Clio analyze usage patterns while protecting user data?" It sits in the Consumers collection, which covers the Claude Free, Pro and Max plans. For the broader part of his talk, the same collection offers a companion article, "How does Anthropic protect the personal data of Claude users?"